**We're thinking of moving an agent from `claude-opus-5-6` to `claude-haiku-4-5-20251001`. Does the stored-credentials feature in Claude Managed Agents have a different release status on the older model?**

The status is identical. The feature is called vaults: you register an end user's third-party credentials once and reference them by ID when creating a session. Vaults are in beta on every model, and both `claude-opus-5-6` and `claude-haiku-4-5-20251001` are supported. They belong to the Managed Agents API, which itself has beta status for all models, so no model choice gives you a non-beta version. The beta header `managed-agents-2026-04-01` is required either way. The vault reference is also a per-session parameter, passed as `vault_ids` at session creation.